A single page of results suffices when listing trials from the registry by web fetch: `pageSize` already matches the most ids a group keeps, so `nextPageToken` is left unfollowed. The ids are read from `studies[].protocolSection.identificationModule.nctId` in the JSON response and the overall count from `totalCount`, which the request obtains with `fields=NCTId` and `countTotal=true`. In the Clinical Trial Forecast skill (anthropics/life-sciences), these settings are built into each query's ready-made `api_url`, retrieved through `web_fetch`.